A text-adventure game sends the whole story so far to Claude each time the player types a move. Sessions run long, and the developer is thinking of trimming old scenes by hand just to avoid having the same history reprocessed on every move.

Prompt caching in the Claude API handles multi-turn conversations directly. The developer places a breakpoint, a `cache_control` marker ending the cacheable prefix, on the last content block of the most recently appended turn. In pseudocode, for the last user turn:

```
messages[-1].content[-1].cache_control = {"type": "ephemeral"}
```

Each subsequent request then reuses the entire prior conversation prefix. This works because the cache is a prefix match and a new move is added after the existing story. Rewriting an earlier scene would change the prefix and invalidate everything following the edit.